The ticket-triage skill in Anthropic's customer-support plugin specifies four actions for when a new support ticket turns out to duplicate an existing one. Link the new ticket to the existing ticket. Notify the customer that this is a known issue being tracked. Add any new information from the new report to the existing ticket. Finally, bump the priority if the new report adds urgency, for example because more customers are affected.